Twenty-eight days is the age that triggers removal of Sealed Safety Data when an organization in the Enterprise Frontier Safeguards (EFS) beta keeps that data in its own Google Cloud Storage bucket. Each object is measured by its own age. The mechanism behind the deletion is the bucket's own set of lifecycle rules, which your team should leave untouched.